A software architect planning a system with many AI agents wants to know which capabilities a company expecting very large numbers of them was concentrating on. Anthropic's customer case study on ChatAndBuild, a no-code platform where users create AI applications and agents in natural language, lists three. As ChatAndBuild scaled toward millions of NFAs, it was pushing Claude's capabilities in novel directions: persistent learning, cross-agent collaboration and complex reasoning chains. The case study uses the abbreviation NFAs without spelling it out, and it does not name the Claude model version. It presented these directions as part of ChatAndBuild's vision beyond its achievements at the time, so the architect should read them as work underway rather than finished results.